**Why a remote screen share may fail to subscribe in the Zoom Video SDK for Windows**

Viewing another participant's screen share in a Windows application cannot be done by copying the approach used for video, where the canvas is taken from the user object. The Zoom plugin's `video-sdk/windows` skill states that the following call does not work for remote screen shares:

```cpp
user->GetShareCanvas()->subscribeWithView(hwnd, ...);
```

The application has to wait for the `onUserShareStatusChanged` callback and take the share canvas from the object delivered there. In the Zoom Video SDK for Windows, that object is the `IZoomVideoSDKShareAction`.